**Why stale context still costs time on each agent turn**

Files that an agent has already read and taken notes on do not become free once they stop being useful. As long as they remain in the context window, each new turn processes them along with everything else, so a longer context means a longer wait on every request to the Claude API. Usefulness makes no difference to this cost, because the whole context is processed. The Claude Cookbook (March 20, 2026) identified this length-dependent delay as prefill latency.